Fast mode for Claude Opus 4.8 opened as a research preview on May 28, 2026, and it was offered on the Claude API only. Fast mode provides significantly faster output token generation at premium pricing. The same release deprecated fast mode for Claude Opus 4.6, with removal set for approximately 30 days after launch. Anthropic named two migration targets: fast mode for Claude Opus 4.8 and fast mode for Claude Opus 4.7.